A folder with no version control, or one managed by something other than Git, can still get a full vulnerability scan from the Claude Security plugin in Claude Code. What it can't get is a scan limited to a diff or commit, or patches built from the findings. Those two jobs, change scans and patch creation, list Git as a prerequisite and don't support any other version control system.